Tomasz is building a Model Context Protocol (MCP) client for his hospital supplier's staff. He found a proposal on company sign-in marked "Final" and started copying its steps into his ticket list as hard requirements. A reviewer asked whether the protocol might have moved on since then.

The reviewer has a point. SEP-990, "Enable enterprise IdP policy controls during MCP OAuth flows" (created 2025-06-04), is kept as a historical record of the design as it was accepted. Changes made to the protocol after finalization do not appear in it. IdP here means identity provider, the organization's login system.

Tomasz can read SEP-990 to understand the idea and the original flow. For what his client must actually do, he should work from the current MCP specification and check its changelog, because those are where the authoritative requirements live.